On a freelance invoicing app, users approve the login at Claude and bounce back, yet the server finds no stored values to compare against. The app keeps everything under one session cookie set to `SameSite=Strict`, and the team would rather not loosen it.

Sign in with Claude (beta) has the back end store three random values for each attempt: `state`, `nonce` and a PKCE code verifier. A cookie ties them to the user's browser, and that cookie has to arrive on the redirect coming back from `auth.claude.com`. For that reason it needs `SameSite=Lax`.

The main session cookie doesn't have to change. The team can issue a second cookie just for the sign-in attempt, mark it `SameSite=Lax`, and leave the main one at `Strict`. The callback handler then uses the new cookie to find this browser's stored values.